**Where to vet destinations, limit uploads and report browser state**

Three jobs arise for a web agent that have no counterpart on the computer toolset. Vetting an address ahead of every `navigate` to a URL is done by `url_policy` in Python or `urlPolicy` in TypeScript. Setting the roots for uploads and the exposure of download paths is done by `file_policy` or `filePolicy`. Supplying the state report is done by a method named `_browser_state` in Python, and by `browserState` in TypeScript. Only the browser toolset class, in beta in both Claude SDKs, offers these three.